`clear` and `quit` are the two commands of the command-line chat in the Python tutorial client for the Model Context Protocol (MCP). Typing `clear` forgets the current conversation and starts a new one, and typing `quit` exits the client. An error in one query does not close the chat: the failure is reported and the session continues with the next prompt. Pressing Ctrl-C stops the client at once.